An in-house head of litigation oversees dozens of cases and wants one consistent way to open them, record developments, prepare for calls and shut them down.

The litigation-legal plugin in Anthropic's Claude for Legal repository covers a matter's lifecycle with five commands:

```
/litigation-legal:matter-intake
/litigation-legal:matter-briefing
/litigation-legal:matter-update
/litigation-legal:matter-close
/litigation-legal:portfolio-status
```

When a new suit arrives, `matter-intake` takes it in and writes `matter.md` and the history. Before a call, `matter-briefing` gives a deep briefing on that one matter. After a development, `matter-update` appends a dated event to the matter's history. At the end, `matter-close` archives the matter and retains the record. To see everything at once she runs `portfolio-status`, a portfolio rollup of risk, deadlines and stale matters. Each result is a draft for attorney review, not legal advice.